The tres-export-3rd-party-contacts skill in the TRES Finance plugin for Claude Code tells Claude to save its finished XLSX workbook to the outputs directory under a descriptive filename. Spaces and special characters in the name are replaced with underscores. The suggested pattern includes the organization name and the date:

```
tres_3rd_party_contacts_<org_name>_<date>.xlsx
```